Hemoglobin <8 g/dL, an absolute neutrophil count (ANC) <1.0 × 10^9/L, and ALT >3× the upper limit of normal (ULN) are example cutoffs in the clinical-trial-protocol skill from Anthropic's anthropics/healthcare repository. They illustrate Potentially Clinically Significant (PCS) values, for which a protocol sets a threshold per lab parameter. To track worsening over the trial, the skill compares each participant's baseline CTCAE grade with the worst later grade for hemoglobin, ANC, platelets, creatinine, ALT, AST and bilirubin, in displays called shift tables.